A solar monitoring service has Claude plot monthly output and needs the picture on its own disk to attach to customer emails. The developer holds a list of file IDs but no image yet.

Those IDs come from the Claude API's code execution tool, which runs code in a sandboxed container and reports an ID in its tool result for each file saved to the output directory. The Files API turns an ID into a local file. In the Python SDK, with `file_ids` holding the collected IDs:

```python
client = Anthropic()

for file_id in file_ids:
    file_metadata = client.files.retrieve_metadata(file_id)
    file_content = client.files.download(file_id)
    file_content.write_to_file(file_metadata.filename)
    print(f"Downloaded: {file_metadata.filename}")
```

The `retrieve_metadata` call supplies the filename, `download` fetches the content, and `write_to_file` saves it under that name. The email job can then attach the saved plot.